# Push or pull: two ways to learn how scheduled triggers went

An application built on Claude Managed Agents (beta) scheduled deployments can either be told about trigger outcomes or ask for them. Both routes lead to the deployment run, the record made for each attempt to start a session from the schedule, successful or not. Runs make failures visible apart from the session lifecycle, such as those caused by rate-limited session creation or an archived `environment`.

**Push: webhooks.** Choose this when something should react as outcomes occur. Deployment run events report the result of each scheduled run, and Deployment events report lifecycle changes of the deployment itself. A handler for a `deployment_run` event reads the run ID from `data.id` and fetches the record:

```
GET /v1/deployment_runs/{deployment_run_id}
```

**Pull: listing.** Choose this for reviewing history. In the Python SDK, `client.beta.deployment_runs.list(deployment_id=deployment.id)` iterates over all runs, and `run.session_id or run.error.type` gives a one-value outcome for each. Adding `has_error=True` keeps only the failures:

```python
for run in client.beta.deployment_runs.list(
    deployment_id=deployment.id,
    has_error=True,
):
    print(run.created_at, run.error.type, run.error.message)
```

**Interpreting a failure on either route.** A failed run carries an `error` object whose `type` explains why session creation was rejected. Examples are `session_rate_limited_error`, `agent_archived_error` and `environment_archived_error`. The `message` adds detail: a run that failed with `environment_archived_error` can show `session_id: null` together with a message that environment `env_01abc` is archived.